The upload update is one of two paths in Mode 4 of the integration-management skill in Anthropic's corporate-legal plugin. It begins when a workstream owner or outside counsel sends a status document. The skill directs Claude to read that document, match the items it describes to entries in the post-closing integration tracker by counterparty name or by workplan item description, and update the status fields. Any item that matches no existing entry is flagged, since it may be a new item to add.